**QuickNode rate-limit tools**

QuickNode's connector for Claude, which handles blockchain infrastructure management, has five tools for rate limits. One, `update-endpoint-rate-limits`, is named for an endpoint's rate limits. The remaining four work at the method level:

```
list-endpoint-method-rate-limits
create-endpoint-method-rate-limit
update-endpoint-method-rate-limit
delete-endpoint-method-rate-limit
```

The QuickNode listing in the Claude marketplace says rate limits can be configured from natural language.